A credential update in a Claude Managed Agents vault (beta) has a short list of targets: the secret values, the `display_name`, and, on environment variable credentials only, `injection_location`. That last object has the boolean fields `header` and `body`, which decide which parts of an outbound request receive the secret. Its fields merge individually, so sending `{"body": false}` turns off body substitution and leaves `header` as it was. An update that would disable both locations returns a 400 error.